When a department head retired, the identity team disabled her directory account as usual, but the request to deactivate her in Claude for Government came back rejected. She was her organization's primary owner.

The rejection comes from SCIM provisioning, the directory sync between an identity provider and Claude for Government. Release 2026.09.16.1 changed it to reject requests to deactivate an organization's primary owner or a tenant's last admin until ownership is transferred or another admin is added. The team has to transfer ownership first and then deactivate her. For a tenant's last admin, adding another admin comes first.

The same release covered a related case. When an identity provider deactivated, or changed the email address of, a member not yet linked to their directory entry, SCIM began returning an error that says what to do first.